**Q: How do the Zoom WebSocket payloads differ between a meeting starting and a meeting ending?**

Two events are involved: `meeting.started` is triggered when a meeting begins, and `meeting.ended` is triggered when a meeting ends. In the samples from the WebSockets event reference of the partner-built Zoom plugin for Claude, the event-specific `payload.object` of both has `id`, `uuid`, `host_id`, `topic` and `start_time`.

The `meeting.started` sample adds `type` and `timezone`. The `meeting.ended` sample has `end_time` and `duration` instead:

```json
"object": {
  "id": 1234567890,
  "uuid": "abcdefgh-1234-5678-abcd-1234567890ab",
  "host_id": "xyz789",
  "topic": "Weekly Team Sync",
  "start_time": "2024-01-25T10:00:00Z",
  "end_time": "2024-01-25T11:05:00Z",
  "duration": 65
}
```